# Code review: a per-key spend query against the Claude API cost endpoint

The submitted request targets the beta endpoint Get Cost By Dimension and aims to total everything one API key spent, hiding deleted users:

```
GET /v1/organizations/analytics/cost?starting_at=2026-02-28T23:59:59Z&actor_ids[]=apikey_...&exclude_deleted_users=true&group_by[]=cost_type&limit=20
```

**Wrong filter.** An `apikey_` entry in `actor_ids[]` matches only usage attributed to the key itself. Usage on that key attributed to a user (`user_...`) or service account (`svac_...`) is missed. `api_key_ids[]` matches every request the key authenticated, regardless of attribution. If keyless usage should appear too, add the empty entry `api_key_ids[]=`; grouped by `api_key_id`, it shows as null.

**Missing grouping.** `exclude_deleted_users` (default false) requires `group_by[]=actor`. It removes only rows whose `actor` is a `user_actor` with `deleted: true`; other actor types and null actors remain.

**Misleading timestamp.** A time in the final second of a minute counts as the start of the next minute, so this range begins at `2026-03-01T00:00:00Z`. Write that value directly.

**Page-size assumptions.** The author's loop stops when a page holds fewer than 20 rows. Excluding deleted users can leave a page shorter than `limit`, so pagination must rely on `has_more` and `next_page`. Pages can also run longer, because `cost_type` and `token_type` don't count toward `limit`. `cost_type` yields a row per component (tokens, web search, code execution and `session_usage`, Claude Managed Agents session time). Adding `token_type`, whose rows carry `cost_type: "tokens"`, would return per-token-type rows plus the web-search, code-execution and session-usage rows.

```
GET /v1/organizations/analytics/cost?starting_at=2026-03-01T00:00:00Z&api_key_ids[]=apikey_...&exclude_deleted_users=true&group_by[]=actor&group_by[]=cost_type&limit=20
```